After years of saved chat history, a customer support manager still answers the same questions from colleagues each month and asks why the archive never seemed to help. Jaime DeLanghe, Slack's Chief Product Officer, recognizes this. In Anthropic's article on how Slack builds human-agent teams, she says: "I have so many research papers from the early days at Slack that showed that, actually, no, conversation doesn't turn into knowledge." In her words, it is a lot of stuff that "just hangs out there and people still have to repeat themselves." The article calls workplace conversation the "exhaust" of people working together and says that making sense of all of it wasn't humanly possible. Its conclusion is that this is now an agent's job, so the manager can hand the history to an agent.